**Nervous question before I run this in production: if I archive a Claude Managed Agents environment, do the sessions currently working in it get cut off?**

They keep going. Archiving makes the environment read-only and lets its existing sessions continue. In the Ruby SDK it is a single call in the beta namespace that takes the environment ID:

```ruby
client.beta.environments.archive(environment.id)
```

That behavior makes archive the fitting choice for an environment that still has sessions. Deleting is not available in that state, because `client.beta.environments.delete(environment.id)` is allowed only when no sessions reference the environment.